Someone who wants to work out a likely tax refund inside Claude, or reach a live tax expert, can find a plugin for both purposes in the Claude marketplace. The listing sums up its function in the phrase "estimate tax refunds and connect with live tax experts." That plugin is named Intuit TurboTax, and users add it through the marketplace page's "Add to Claude" link.